Partners at a fund, or an investment committee (IC) doing a quick screen, are the intended readers of the document Claude produces after screening an inbound deal with Anthropic's private-equity plugin. That document is a one-page screening memo, reached after Claude has extracted the deal facts, checked them against the fund's criteria and given a quick assessment. It is the final output of the deal-screening skill in the anthropics/financial-services repository.